# Multiple-choice quiz: deploying a corrected MCP tunnel value in Claude Enterprise

In each question, the wrong tunnel domain or ID has been identified. "Setup" is the tunnel's setup component, which stores both values at its first run. Research preview tunnels need release 3.0.0 or later for these steps.

**1. The install was made with `kubectl apply`. What do you do?**
(a) Remove the stored domain and run setup. (b) Check the server certificate against the correct domain.

Answer: (b). A `kubectl apply` install always uses your own server certificate, and setup doesn't run with that option. Renew the certificate for the correct domain if a check fails, then apply the change in the cluster.

**2. Argo CD manages the install, and setup issues the certificate. How do you run setup?**
(a) Sync with `setup.force` set. (b) Start a full sync with no `setup.force`.

Answer: (b). The flag `--set setup.force=true` belongs to the `helm upgrade` command, placed after `-f values.yaml`, on Helm installs without Argo CD.

**3. On Docker Compose with a setup-issued certificate, the first host is right and one host added from it is wrong. What applies the fix?**
(a) A new setup run on the first host. (b) Copying the first host's certificate to that one host.

Answer: (b). Leave the stored domain and setup alone. Before the copy, correct the added host's `.env`, and store a connect token on it if the ID is new.

**4. How do you confirm the correction?**
(a) Follow the steps for both certificate types. (b) Test the tunnel with a tool call.

Answer: (b). Complete only the steps that match your server certificate, whether your own or one that setup issues, and then run the test.